### If the Compliance API is off over a weekend, does it catch up on Monday?

*I assumed events queue somewhere and get backfilled when the switch goes back on. We're a standalone Claude Console org.*

There is no catch-up. Activity that isn't recorded while the Compliance API is off can't be recovered later, so the weekend would remain a gap in your Activity Feed, the log of organization events.

The rest is reversible. In a standalone Claude Console organization without Enterprise Frontier Safeguards, an organization admin can turn off the **Compliance API** toggle. Events recorded before that point aren't deleted, and recording resumes once the toggle is back on. Two things are still recorded during the pause: the setting change itself and Access Transparency events.